Ingrid, who maintains an open-source charting library, is partway through a rebase that stopped on a conflict. The list of changes beside her Claude Code conversation hasn't moved since the rebase began, and she assumes it has frozen.

The diff panel, which `/diff` opens in fullscreen rendering on Claude Code v2.1.287 or later, holds still on purpose. During an unfinished merge, rebase, cherry-pick, or revert, it keeps showing the changes it last read from git. This stops it from filling with the operation's incoming changes.

The panel updates at its first refresh after the operation ends, for example when Claude next edits a file. Ingrid resolves the conflict, completes the rebase, and asks Claude for the next fix. As soon as Claude edits a file, the panel reads from git again and shows the current changes.